The Unsplash plugin for Claude, which finds free HD images from Unsplash, includes six tools for managing collections. Four are named for actions on a whole collection: `create_collection`, `create_collection_from_bookmarks`, `update_collection` and `delete_collection`. Two more are named for actions on an asset within one: `add_asset_to_collection` and `delete_asset_from_collection`. The plugin's Claude marketplace listing gives each of these names in its tool list.